Tom owns the Claude Team organization for a small agricultural genetics firm and has never limited which desktop add-ons his colleagues can use. A breeder emails him asking for approval to use ToolUniverse, and Tom wonders what he has to add on her behalf.

He only has to check one setting. On Team and Enterprise plans, the Desktop Extension Allowlist restricts which desktop extensions users can access. Tom opens Admin settings > Connectors, clicks the "Desktop" tab and confirms that "Allowlist" is toggled off. When it is off, everyone in the organization can already access the Desktop Extension directory. The breeder can install ToolUniverse, which gives Claude 600+ vetted scientific tools, like any individual user: download the Claude Desktop App, go to Settings > Extensions, click "Browse extensions", click "ToolUniverse" and click "Install".